Three different agents at a solar installation company need to write customer quotes the same way, and a developer has been pasting the same block of quoting instructions into each system prompt. A colleague mentions that a custom quoting skill already sits in the organization's library.

The Skills field in the Claude Console agent builder for Claude Managed Agents is where that skill gets attached to an agent. The field accepts two kinds: Anthropic skills, and custom skills from the organization's library. For each of the three agents, the developer opens the builder, goes to Skills and attaches the quoting skill from the library instead of pasting text again. An Anthropic skill is attached through the same field if one fits the job. The Console agent builder is in beta on every model.